**Choosing a name for your own search tool**

You've written a log searcher and want a Claude Managed Agents (beta) agent to call it as a custom tool, one that your application executes. Calling it `grep` fails with a 400 error, since that matches a built-in agent tool. Calling it `mcp__logs` or `ant__logs` fails the same way because of how those names begin. A name like `logs_search` passes all three checks that apply to the `name` of a new custom tool: no `mcp__` prefix, no `ant__` prefix, and no match with a built-in tool.